# What each kind of Claude API tool can be configured with

Six optional properties can decorate an entry in the `tools` array of a Claude API request, controlling how it loads, who calls it and how its inputs are validated. Reading them by tool type shows where the gaps are.

**User-defined tools** have access to all six: `cache_control`, `strict`, `defer_loading`, `allowed_callers`, `input_examples` and `eager_input_streaming`. The last of these, which turns on fine-grained input streaming, exists for no other tool type.

**Server tools**, such as web search, run on Anthropic's infrastructure. They do not take `input_examples`, the sample input objects that show Claude how to call a tool.

**Anthropic-schema client tools**, such as `bash_20250124`, are executed by your application and do take `input_examples`, apart from the toolsets and the wait tool described below.

**The MCP connector's `mcp_toolset`**, which needs an `mcp-client` beta header, supports neither `strict` (names and inputs follow your definitions) nor `allowed_callers` (a restriction on callers, used for programmatic tool calling). Its `defer_loading` behavior comes from the MCP toolset configuration.

**The client toolsets** `computer_toolset_20260801` and `browser_toolset_20260801` each declare a fixed set of member tools. They reject `strict: true` and `input_examples`, and `["direct"]` is their only permitted `allowed_callers` value. `defer_loading`, which holds a definition out of the initial system prompt until tool search returns a `tool_reference` for it, belongs to individual members in `configs`.

**The wait tool**, `wait_20261101`, accepts `cache_control` alone and answers any of the other five with a 400 error.